**`response.content` after an image request**

`response.content` holds the blocks of Claude's reply when `client.messages.create` returns in the Anthropic Python SDK. Each block has a `type`. The Claude Cookbook image tutorial (March 3, 2024) keeps only the blocks whose `type` is `"text"`, reads each one's `text` attribute, and joins them with an empty string to print the answer from `claude-opus-5-5`. In this code, `client` is an `Anthropic()` client and `message_list` contains the image and prompt.

```python
response = client.messages.create(model="claude-opus-5-5", max_tokens=2048, messages=message_list)
print("".join(block.text for block in response.content if block.type == "text"))
```